**Design note: SDK installation across a multi-language fleet on `bedrock-runtime`**

Four services, written in TypeScript, Go, PHP and Ruby, call Claude on Amazon Bedrock's `bedrock-runtime` endpoint through Anthropic's client SDKs. This note records what each one installs.

*TypeScript.* The Bedrock SDK is its own package. The `@0` suffix holds it at the last major version before API version `2026-10-21`, a version that Claude models numbered 4.6 or lower don't support on Bedrock.

```bash
npm install @anthropic-ai/bedrock-sdk@0
```

*Go.* Bedrock support is fetched from the `bedrock` path of the Anthropic Go SDK.

```bash
go get github.com/anthropics/anthropic-sdk-go/bedrock
```

*PHP.* One Composer command brings in the Anthropic SDK, capped below 1.0, together with the AWS SDK for PHP.

```bash
composer require "anthropic-ai/sdk:<1.0" aws/aws-sdk-php
```

*Ruby.* The Gemfile gets two entries.

```ruby
gem "anthropic", "~> 1.0"
gem "aws-sdk-bedrockruntime"
```

*Listing models.* The TypeScript, Go and Ruby services also list the models that Bedrock offers. Doing so takes AWS's Bedrock client, an additional install in each of these languages:

| Language | Extra install |
|---|---|
| TypeScript | `npm install @aws-sdk/client-bedrock` |
| Go | `go get github.com/aws/aws-sdk-go-v2/service/bedrock` |
| Ruby | `gem "aws-sdk-bedrock"` in the Gemfile |

The two Ruby gem names are easy to confuse. `aws-sdk-bedrockruntime` belongs to the basic SDK setup, while `aws-sdk-bedrock` is the addition for listing models. A future C# service would add `AWSSDK.Bedrock` for the same purpose, and a Java service would add `software.amazon.awssdk:bedrock`.